Copying the Google Cloud client example into a museum audio-guide backend, a Rust developer finds that a plain `cargo add anthropic` was not the whole setup. The example imports `anthropic::platforms::vertex`, and that module belongs to an optional part of the library.

The Anthropic Rust SDK (the `anthropic` crate, in beta) keeps such parts behind Cargo features, which are named switches that a project turns on for a dependency. One command pattern covers all of them: `cargo add anthropic --features <feature>`. For the Google-managed Claude Models on Google Cloud, the feature name is `vertex`:

```bash
cargo add anthropic --features vertex
```

Other names go in the same position. `test-util` brings a mock client, `admin` brings the Admin API, and `native-tls` replaces rustls with the system's TLS library. Since the SDK is in beta, minor releases before version 1.0 can include breaking changes.